The Anthropic Rust SDK is the library that gives Rust applications access to the Claude API. Its calls are async, and each request and each response is represented by a Rust type. The SDK is currently in beta, which affects upgrades: until version 1.0 arrives, a minor release is allowed to contain breaking changes.